# Questions about expired and missing Resumable Messages tokens

Resumable Messages is a beta feature of Claude Platform (header `resumption-2026-10-08`) in which a resumption token resumes an unfinished turn. Two 400 error codes concern a token that can't be used or isn't there.

**What does `resumption_token_unusable` mean?**
One of three things happened: the token expired, the request falls outside the token's scope, or the API can't use the token. A scope problem is fixed by sending the request again from inside the scope. In the other cases, continue without a token.

**Why does a request with no token get `resumption_token_required`?**
Its `messages` ends in a server tool call, a server tool result, or an incomplete `thinking` block. On a message thread, the code also appears when a continue request from a paused response has no token and empty `messages`. Send the token. If you have none, continue without a token.

**The request carries a fallback credit token. Why does the same error appear?**
A fallback credit token with no resumption token also triggers `resumption_token_required`, and the fix differs. That kind of token comes from a request without Resumable Messages, so its retry should also go out without `resumption`.

**What does "continue without a token" involve?**
The phrase refers to three options for an unfinished turn with no usable token. You can retry an earlier resuming request, start the turn again, or ask Claude to continue with a new `user` message. When the context window is full, shorten the conversation and start again.

**Do those options cover every stop?**
They don't. An `end_turn` stop and a `tool_use` stop each follow separate steps.